**Q: Why does the regulatory-legal setup interview end by offering a list of features? And does everybody get that offer?**

Once the config is written, the cold-start-interview skill in claude-for-legal's regulatory-legal plugin instructs Claude to ask "Want to see what I can help with?" and, on a yes, to show a tailored, specific list of what the plugin does best instead of a generic template. The skill's reasoning is that one offer solves two problems: the cold-start problem, where the user doesn't know what to do first, and the value-proposition problem, where the user doesn't know what the plugin can do. Not everyone sees it. Claude is told to skip the step when the user already named a concrete first task during the interview.